The coffee roaster's spring blend has been dropped from the range, but a Rust job has already sent Claude a group of prompts asking for its tasting notes, label copy and newsletter text. The job used the Message Batches API, where requests are submitted together and collected later. The developer wants to call the whole thing off.

The Anthropic Rust SDK has a method for this on the batches handle. It takes the batch's id:

```rust
let batches = client.messages().batches();
batches.cancel(&batch.id).await?;
```

Here `batch` is the value that `batches.create(requests).await?` returned, and `batch.id` is the same id that the job uses for `retrieve` and `results`. If the roaster's code reads that batch's results, canceled requests match neither `MessageBatchResult::Succeeded` nor `MessageBatchResult::Errored`. They land in a final `other` arm, where `other.kind()` reports the kind.